Don't type `:streamRawPredict` into the gateway URL, even if you want streamed replies. A self-hosted Claude Managed Agents server makes that swap itself, replacing `:rawPredict` with `:streamRawPredict` when it sends a streamed call. The address you configure finishes with `/{model}:rawPredict`, in which `{model}` is the placeholder for the model ID, whether streaming is on or off. This rule covers `inference.gateway.url` when `inference.provider` is `gateway` and `inference.gateway.format` is `vertex-raw-predict`. The format does not stream unless you turn on `inference.gateway.streaming`.